**Artifacts in Claude for Legal: An Introduction**

An artifact, in Anthropic's usage, is an interactive tool, such as a tracker or a dashboard, that a team can use and share in Claude. On October 28, 2026, Anthropic introduced a set of ready-to-use artifacts for legal work in Claude for Legal. Legal professionals can adapt them with their own data and connectors and share them with colleagues across the business. Anthropic explained the release by pointing to what it had heard since launching Claude for Legal in May: legal teams had most often asked for simpler setup and easier ways to work with colleagues.

The artifacts are collected in a legal gallery, and each is aimed at a specific task, such as reviewing a stack of contracts, tracking regulatory changes, or taking in legal requests from the business. Every artifact opens with an example, so a professional can see how the work comes together before adding data and connectors. Each answer or output carries a link to its source.

Anthropic describes a three-part division of labor. The legal professional brings documents and sources, Claude completes the first pass, and a lawyer applies judgment to the results.

Two gallery artifacts show the source-linked approach in research work. Cite check sets a legal document against its sources and flags three kinds of problem: quotes that don't match, wrong page numbers, and sources that don't support the claim. Jurisdiction survey matrix takes one legal topic, data breach notice rules for example, and compares it across states or countries in a single table, linking to the underlying law.